**The hidden whitespace warning for MCP configuration in Claude Code**

The hidden whitespace warning appears in `claude mcp list` output and in `/mcp` when a Model Context Protocol (MCP) server's configuration has leading or trailing whitespace. It names the affected fields without echoing their values:

```
Leading or trailing whitespace in: headers.Authorization
```

Claude Code inspects `command`, `url`, each `args` entry, and both key names and values under `env` and `headers`. A common cause is pasting a token with a trailing newline. Nothing is trimmed and values are used exactly as written, so edit the configuration yourself.